**Q: I've shipped plenty of OAuth clients that fetch one metadata URL. Why does MCP make me probe several?**

The Model Context Protocol (MCP) specification, version 2026-07-28, gives two reasons for saying clients MUST attempt multiple well-known endpoints when discovering authorization server metadata. One is that issuer URLs, which identify authorization servers, come in different formats: `https://auth.example.com/tenant1` has a path component and `https://auth.example.com` has none. The other is interoperability with two standards, OAuth 2.0 Authorization Server Metadata (suffix `oauth-authorization-server`) and OpenID Connect Discovery 1.0 (suffix `openid-configuration`). The approach is based on RFC 8414 Section 3.1 for the OAuth request and RFC 8414 Section 5, "Compatibility Notes", for OpenID Connect.